**Worked Example: Sorting Requests to the Markifact DV360 Plugin**

Consider a user who has Display & Video 360 by Markifact, a plugin from the Claude marketplace on claude.com for creating, managing and reporting on Display & Video 360 (DV360) inside Claude. The plugin's listing sets one rule over its actions: "Every change waits for your approval." Four imagined requests show how that rule meets the capabilities that the listing claims for Markifact's Display & Video 360 MCP, the part of the plugin that works with DV360.

1. *"Pull a report for me."* Pulling reports is a listed capability. The approval rule is worded around changes, and this request asks for information.
2. *"Raise this budget."* Budgets are among the things the listing says the MCP manages. A new budget figure is a change, so it waits until the user approves it.
3. *"Adjust the pacing and the targeting."* Both pacing and targeting appear in the listing as managed items. Since the rule covers every change, neither adjustment goes ahead before approval.
4. *"Update my keyword list and this channel."* Keyword lists and channels complete the set of five managed items, and edits to them are held for the user's approval in the same way.

Three of the four requests alter something in DV360, and by the listing's account those alterations stay pending until the user agrees to them.